Hiro is writing a Swift app and accepted Claude Code's offer to set up language support. A short message mentioned restarting, and he kept working. Several edits later, Claude still hasn't reported a single type error.

The offer was the **LSP plugin recommendation** dialog, which proposes a code intelligence plugin, here `swift-lsp`, that connects Claude Code to a language server such as `sourcekit-lsp`. Selecting **Yes, install** makes Claude Code install the plugin for the user's account. If the words `restart to apply` appear afterward, the language server isn't loaded yet, and a new session is required to load it.

Hiro exits and runs `claude` again in his terminal. To verify, he asks Claude to introduce a type error in a Swift file and then fix it. A `Found N new diagnostic issues` line under the edit confirms that the server started.